`generateEmailMessage` is the helper that the Zoom plugin for Claude's Zoom Mail reference uses to prepare an email for the Zoom Mail REST API, which requires messages in RFC 2822 format and base64 encoded. It joins the From, To and Subject headers with the body and encodes the string with `btoa()`. The result is then POSTed as JSON in a `raw` field, with an `Authorization: Bearer` access token and `Content-Type: application/json`.

```javascript
function generateEmailMessage(from, to, subject, body) {
  const message = `From: ${from}\nTo: ${to}\nSubject: ${subject}\n\n${body}`;
  return btoa(message);  // Base64 encode
}
```